The Claude Message Batches API, which processes groups of Messages API requests asynchronously, limits the size of each batch in two ways. One batch can contain up to 100,000 requests, and it can be up to 256 MB in size. A developer preparing a submission to `POST /v1/messages/batches` checks both the request count and the total size.